To know that an interrupted Claude Managed Agents session has really finished, keep consuming its event stream. An idle event with the stop reason `requires_action` means the agent is waiting on the client, so it is no signal to exit. Termination, or idleness for any other reason, is. This TypeScript loop encodes both exits:

```ts
for await (const event of stream) {
  if (event.type === 'session.status_terminated') break
  if (event.type === 'session.status_idle' && event.stop_reason.type !== 'requires_action') break
}
```

This drain follows a `user.interrupt`, and a call to `sessions.retrieve()` afterward lets the client check where the session ended up.